**Entries written at the 1-hour duration under a duration change**

Prompt cache entries written at 1 hour remained readable when a conversation changed duration in Anthropic's test of October 21, 2026, run on the Messages API with Claude Fable 5.1, Claude Opus 5.5, Claude Sonnet 5.5 and Claude Haiku 5.5. Two cases showed it, each 12 times out of 12. A 5-minute request on a conversation cached at 1 hour read everything and wrote only its new turn. A system prompt cached at 1 hour from the first request was still read when a 5-minute conversation moved up to 1 hour.